# Multiple-choice check: edge cases in EFS customer-owned storage

All questions concern Enterprise Frontier Safeguards (EFS, in beta) with a customer-owned Amazon S3 bucket, which Anthropic accesses through IAM roles.

**1. You selected Not copied to your storage under Safety Case and Transcript storage in the Claude Console. Sealed Safety Data still goes to the bucket. What next?**
(a) Delete the storage destination. (b) Remove the roles. (c) Neither.
*Answer: c.* That option stops Transcripts and Safety Cases only, and the remaining retirement steps don't apply to a bucket that still receives Sealed Safety Data.

**2. Anthropic's access is gone. What happens to Sealed Safety Data in the bucket?**
(a) It goes with the roles. (b) It stays until you delete it.
*Answer: b.* Transcripts and Safety Cases differ: they stay until the bucket's lifecycle rules expire them.

**3. The Terraform removal command for the roles prints `-target` warnings. Is that a reason to abort?**
(a) Yes. (b) No.
*Answer: b.* The warnings are expected. What matters before typing `yes` is that the plan lists nothing but `aws_iam_role` and `aws_iam_role_policy` resources.

**4. A Draining bucket (once used, now on no workspace) with fixed role names has lost its roles. You select it and the save succeeds. Are writes working?**
(a) The save proves it. (b) The save proves nothing here.
*Answer: b.* With fixed role names, or on Claude Platform on AWS, a **Draining** bucket isn't checked before the save. Get the roles back before selecting it.

**5. How does a move from S3 to Google Cloud Storage begin?**
(a) With the S3 bucket-change steps. (b) With your Anthropic account team.
*Answer: b,* because Anthropic limits the number of buckets.